**Repeat delivery of nested instructions to non-fork subagents**

Once a parent agent loop in Claude Code has been given a subdirectory's `CLAUDE.md`, the engine does not give it a second time to a non-fork subagent. A nested `AGENTS.md` is delivered again: the non-fork subagent gets it the first time it does a `Read` under that directory, regardless of what the parent already received. Forks show no such mismatch and line up with the engine on both sides. The repeat delivery comes from agents-md, the mod that loads `AGENTS.md` under `claude-md-or-agents-md` and `claude-md-and-agents-md`.